**Sizing a thinking budget on an older Claude model**

On older Claude models, which predate adaptive thinking as used by Opus 4.6+ and Sonnet 4.6+, extended thinking is switched on with an explicit token count. The count has a floor of 1024 and has to stay strictly below the request's `max_tokens`, so an equal value is not valid. The Claude API field for it is `budget_tokens`, sent with type `"enabled"`, as in this TypeScript fragment:

```typescript
max_tokens: 16000,
thinking: { type: "enabled", budget_tokens: 8000 },
```